**Denying every tool in a TypeScript Agent SDK session**

To take all tools away from Claude in a Claude Agent SDK session, pass the wildcard `"*"` as the entry of the `disallowedTools` option. Enumerating names from the SDK's exported list of built-in tools won't achieve the same result, since MCP tools and several built-in ones aren't in that list and would remain available. The list to avoid for this purpose is the alpha constant `BUILTIN_TOOL_NAMES` (Agent SDK v0.3.301 and newer).

```typescript
import { query } from "@anthropic-ai/claude-agent-sdk";

for await (const message of query({
  prompt: "Hello",
  options: { disallowedTools: ["*"] },
})) {
  console.log(message);
}
```